**`anthropic.model_request` and `anthropic.tool_use` under a turn span**

`anthropic.model_request` records one model request, and a Claude Managed Agents turn span (`anthropic.session.turn`) has one such OpenTelemetry child for every model request in the turn. The turn also has a child for each outcome evaluation and for each tool that the API runs, except in the cases listed in the tool span reference. A use of the `bash` tool is displayed as:

```text
anthropic.tool_use bash    gen_ai.tool.name = bash
```